**Is a heartbeat in slack-gif-creator just the pulse effect run faster?**

No. In Anthropic's slack-gif-creator skill, the difference lies in the rhythm. Both effects scale an object's size rhythmically, staying between 0.8 and 1.2 of its base size. A smooth pulse comes from this expression:

```python
math.sin(t * frequency * 2 * math.pi)
```

Here `t` is the progress through the animation and `frequency` sets the rate of the pulse. For a heartbeat, the skill has you adjust that sine wave so that it produces two quick pulses followed by a pause. Speeding up the plain pulse would give an even throb without that double beat and rest.